**Availability sheet: session budgets for Claude Managed Agents**

A session budget is an optional hard ceiling on what one Managed Agents session spends, measured at public list rates.

**Status.** Beta. The beta header is `managed-agents-2026-04-01`.

**Platforms.** Budgets are offered in beta on the Claude API, on Claude Platform on AWS, and on Claude Models on Google Cloud (Anthropic managed).

**Models, by family.**

- Fable: `claude-fable-5-2`, `claude-fable-5-1`, `claude-fable-5`
- Mythos: `claude-mythos-5-2`, `claude-mythos-5-1`, `claude-mythos-5`, `claude-mythos-preview`
- Opus: `claude-opus-5-6`, `claude-opus-5-5`, `claude-opus-5`, `claude-opus-4-8`, `claude-opus-4-7`, `claude-opus-4-6`, `claude-opus-4-5-20251101`
- Sonnet: `claude-sonnet-5-6`, `claude-sonnet-5-5`, `claude-sonnet-5`, `claude-sonnet-4-6`
- Haiku: `claude-haiku-5-5`, `claude-haiku-4-5-20251001`

**Where a budget can be set.** There are two places. One is the `budget` field of the request that creates a single session. The other is a Managed Agents deployment, which accepts the same budget and applies it to each session that it starts.

**When a budget can be set.** A session takes a budget only as it is created. If a session already exists without one, a request to attach a budget is refused with a 400 error. On a session that has a budget, changing the cap and removing it are both allowed at any time.

**Data retention.** Sessions are stateful resources, and a transcript stays until you delete it. This holds whether or not the session has a budget. Managed Agents is not eligible for zero data retention (ZDR), with one exception: self-hosted Managed Agents under Legacy ZDR.